MCP Server Cards give Model Context Protocol (MCP) clients an out-of-band way to discover remote servers before choosing or opening a transport. SEP-2127, the proposal created on 2026-01-21 that introduced these metadata documents, explained why they were needed: runtime mechanisms such as the `server/discover` RPC become available only after a client already knows where to connect, so they cannot supply that starting information.